**Task budget charge for the second audit request**

A task budget, the Claude API's advisory token allowance for an agentic loop (beta, `task-budgets-2026-03-13`), charges each request for unseen content plus generated tokens. Anthropic's repository audit example shows both parts in request 2. The `npm audit` tool result is new and contributes 2,800 tokens. Claude then produces 4,000 tokens of thinking and a second tool call, `grep -rn "eval(" src/`. The charge comes to 6,800 tokens, and the resent messages from request 1 add nothing.